**Q: Tiny cleanup: drop the `www.` from our live Sign in with Claude app's homepage, since it redirects anyway. Safe? And could we use `claude-login.example.com` instead?**

Neither is safe. On a live OAuth app, adding, removing, or changing the homepage's hostname restricts sign-in to test users until Anthropic approves it. That includes `www.` and any other subdomain. Putting the old hostname back doesn't lift the restriction, so there's no quick undo.

The second idea triggers a separate rule: a homepage hostname that contains or imitates `claude` or `anthropic` also leaves only test users able to sign in. Keep the current hostname unless you can accept the interruption, and pick a name without those words if you do move. These rules belong to the Sign in with Claude beta and can change.